**Finding the ID of a deleted vault credential**

Code that needs to know which credential was just removed from a vault looks for an ID beginning with `vcrd_`, such as `vcrd_011CZkZEMt8gZan2iYPQfSkw`, in the deletion response. When the Claude API's beta Delete a Credential endpoint answers with its `BetaManagedAgentsDeletedCredential` confirmation, that unique ID is delivered as a string in the field named `vault_credential_id`.